Live sessions can lose their files to a single cleanup command when self-hosted Claude Managed Agents runs on Docker Compose. The sessions at risk are those sitting between turns, still in use and still relying on their volumes. Even when the disk shared with the database is running low, the command to keep off the Docker host is `docker volume prune --all`.